An onboarding template, notes from the hiring manager, and the leave addendum matching where the person will work: these three items are the material for a new hire's first-week plan in Claude Academy's HR example. The addendum is chosen by location, so a hire based in London gets a plan that uses the addendum for London. The instruction to combine the three is saved in a Claude skill, a reusable set of directions for one task, which the team runs as `/first-week-plan`.